The value of `store.backend` determines which concurrency settings apply on a self-hosted Claude Managed Agents server. With `memory`, the relevant key is `limits.max_active_sessions`: at most `64` sessions run a turn at once by default, and `0` lifts the limit. With `postgres`, two `scheduler` keys apply. `scheduler.max_concurrent_turns` defaults to `128` turns per server. `scheduler.claim_poll_interval`, with a default of `1s` and a minimum of `50ms`, is how often a server with a free turn slot checks the database for waiting work.